Planning workshops at a biotech company means knowing who sits in which Claude Enterprise team, and the scheduler app currently takes that from a pasted text file.

The Compliance API supplies it in two steps. List Compliance Groups returns a paginated list of RBAC (role-based access control) groups and groups provisioned through SCIM, the identity-sync standard. For each group ID, List Compliance Group Members returns the people in it:

```bash
curl --fail-with-body -sS -G \
  "https://api.anthropic.com/v1/compliance/groups" \
  -H "x-api-key: $ANTHROPIC_COMPLIANCE_ACCESS_KEY" \
  -H "anthropic-version: 2026-10-21"

curl --fail-with-body -sS -G \
  "https://api.anthropic.com/v1/compliance/groups/rbac_group_01P9qRsTuVwXyZa2BcDeFgHjK/members" \
  -H "x-api-key: $ANTHROPIC_COMPLIANCE_ACCESS_KEY" \
  -H "anthropic-version: 2026-10-21"
```

Get Compliance Group fetches a single group by ID. Both list endpoints accept the same `limit` and `page` parameters as the organization users endpoint, so `next_page` is passed back unchanged as `page` while `has_more` is `true`. The Compliance Access Key needs `read:compliance_org_data` for groups and `read:compliance_user_data` for members.